Single messages and message batches start from the same place in the Anthropic Java SDK. An individual request to the Claude API goes through `client.messages().create(params)`. Batch processing, which the SDK also supports, sits one level deeper under that `messages()` call, in a namespace of its own. For work with message batches on an `AnthropicClient`, the entry point is `client.messages().batches()`.

```java
// One message
Message message = client.messages().create(params);

// Message batches namespace
client.messages().batches();
```